**Q: I want Claude to call my own functions and maybe search the web. Does the Vertex AI course on Claude Academy get into that, and how far does it go?**

Yes, in the module "Tool use with Claude" of the course "Claude with Google Cloud's Vertex AI". The mechanics come first, with lessons on tool functions, tool schemas, handling message blocks and sending tool results. It then moves to multi-turn conversations with tools and to using multiple tools.

The later lessons each address a particular tool or use: the batch tool, tools for structured data, the text edit tool and the web search tool. Both of your interests appear in this one module, your own functions near the start and web search as the last lesson before the quiz.